**How a `configs` entry's policy is saved**

A `configs` entry (C#, Go: `Configs`) is a per-tool setting, and its saved policy depends on what you send with the toolset to Claude Managed Agents on Amazon Bedrock (beta). Sent with no policy, the entry is stored with the toolset's policy from that request. Read from the agent and sent back, it keeps the policy it has, even if the same request changes the toolset's policy. An entry's policy overrides the toolset's.